Over many months, Claude has come to remember how Priyanka, a grant writer at a university foundation, likes her proposals structured. An email says her team is switching to a version of Claude that merges chat and Cowork, and she asks the admin what becomes of that remembered context.

The switch is to the new unified Claude experience, offered on Enterprise plans and named Chat and Cowork unified in admin settings. After the move, memory is moved to a new memory system.

The old memory doesn't necessarily stay around. It may be deleted 14 days later, or sooner if it is past the data retention period, the time limit an organization can choose through its custom data retention setting. The admin should tell Priyanka not to count on the old memory lasting the full 14 days.